**A call we meant to send keyless now carries our key. What changed?**

*We blank out `X-Api-Key` and it has no effect since the SDK upgrade.*

SDKs for Claude API version `2026-10-21` send the key in `Authorization`, so clearing the old header removes nothing. Swap these patterns:

| SDK | No longer works | Use instead |
|---|---|---|
| Python | `extra_headers={"X-Api-Key": omit}` | `extra_headers={"Authorization": omit}` |
| Go | `option.WithHeaderDel("X-Api-Key")` | `option.WithHeaderDel("Authorization")` |
| PHP | `'extraHeaders' => ['X-Api-Key' => null]` | `'extraHeaders' => ['Authorization' => null]` |
| Ruby | `extra_headers: {"x-api-key" => nil}` | `extra_headers: {"authorization" => nil}` |

For an entire PHP client, remove `Authorization` in a middleware. Skip this swap if the request should still send an authentication token, because removing `Authorization` drops the token.